`ant auth status`, in the Claude Platform `ant` CLI, reports status and does not perform a health check. Its output tells you which credential source and workspace the CLI selected, through the rows marked `(active)`. Because the command only reports, its exit status is not something to script against; the useful information is in the text that it prints.